The sprint retro and the on-call handoff should be requested as separate outputs when prompting Claude Cowork. They serve different purposes. The retro is a conversation about what shipped, what slipped and which themes deserve discussion. The handoff is operational, covering open alerts, toil and what the next rotation should watch. Mixing the two in a single document buries both, so the prompt asks for "a separate on-call handoff."